Preserved thinking makes three on-demand compaction errors costlier (Claude API beta, header `compact-2026-09-04`; the `compaction` block is the signed summary that replaces old messages). On models with preserved thinking:

- Omitting the block from a later request invalidates thinking since the swap, plus earlier thinking unless the full history is resent.
- Leaving summarized messages after the block invalidates the thinking in those messages and after them.
- Sending the compaction request with a system prompt or tools that differ from the rest of the conversation invalidates thinking in any turns that are kept.